A long product manual that many Claude API calls draw on can be stored once and named by a short identifier afterward, instead of being uploaded again for every call. The feature that does this is the Files API, and the identifier is the `file_id` returned at upload. One consequence is that the manual stays in Anthropic's storage until someone deletes it or its configured expiration arrives, which makes the feature ineligible for ZDR (zero data retention).